The Admin API can add an OpenTelemetry destination, the setting that tells Claude where to send spans and how to authenticate there. It expects admin credentials that match the platform you use:

- **Claude API:** an admin sign-in to the `ant` CLI, or an `org:admin` token for a service account that holds the admin role.
- **Claude Platform on AWS:** requests signed with your AWS credentials.
- **Claude Models on Google Cloud (Anthropic managed):** your Google Cloud credentials, used through the SDK, the CLI, or HTTP requests.

On the Claude API, a Console Admin API key is always refused for destination changes.